**Models with preserved thinking: a caveat for segmented Claude prompt caching**

Claude models with preserved thinking can return a 400 error to a Messages API request that both edits earlier content and sends thinking blocks back. The caveat matters for prompts with multiple `cache_control` breakpoints, a layout designed so that parts such as knowledge base documents can be updated. While a conversation on one of those models is underway, earlier content should stay as it is, and changes should be sent in a new message.